**Five misconceptions about Claude API version `2026-10-21`**

*"Only live Messages calls are affected."* The Messages API changes reach further than `POST /v1/messages`. They apply to token counting as well, and to each request in a Message Batch created with `2026-10-21`.

*"Once `temperature` is gone, sampling follows some new scheme."* It follows the old defaults. A request without `temperature`, `top_p` and `top_k` samples exactly as a `2023-06-01` request that left them out, with a `temperature` of 1.0.

*"Every model's output will shift."* Claude 4.7 and later models are examples of models that accept only the default values, and these sample as they did before. The difference shows up on models that accept other values, such as Claude Sonnet 4.6. There, a request that lowered `temperature` to get more consistent output no longer gets that effect.

*"A replacement setting must exist."* No other setting replaces it. A request that depends on a non-default sampling value has two paths: drop the parameter, or remain on `2023-06-01`. Sending the parameter on `2026-10-21` returns a 400 error.

*"The name `group_type` has disappeared from the Admin API."* It disappeared from responses only. Lists of organization and workspace rate limits, and the response to setting a workspace's rate limits, now report the value at `group.type`. As a query parameter on the rate-limit list endpoints, `group_type` is unchanged.